**Making sure the agent relies on `SKILL.md` alone**

If an agent still carries state from an earlier test run, or from the work of developing the skill, it may be following more than the instructions in `SKILL.md`. There are two ways to prevent that when evaluating an Agent Skill. In Claude Code and other environments with subagents, hand each run to a child task, which starts fresh. Elsewhere, open a separate session per run. Either approach gives the run what it needs, a clean context.